**Our Claude apps gateway's OIDC client cert is close to expiry and we run several replicas. Can I overwrite the mounted files and be done?**

Overwriting alone changes nothing, because the Claude apps gateway reads the key and certificate for `private_key_jwt` authentication once at boot. A restart is needed. Follow this order so that no token request presents a certificate your identity provider (IdP) doesn't have:

1. Upload the new certificate to the IdP, keeping the old one there.
2. Replace the key and certificate files that `gateway.yaml` loads, and restart the gateway. A rolling restart is fine across replicas, since the IdP holds both certificates until you delete the old one.
3. Remove the old certificate from the IdP once every replica has restarted.

Certificate client authentication requires Claude Code v2.1.284 or later on the gateway server.